**Terraform apply versus CloudFormation redeploy after role removal**

A Terraform apply, run after you removed an Amazon S3 bucket's IAM roles, creates those roles again. A CloudFormation redeploy doesn't do the equivalent: deploying the template a second time leaves Anthropic without access to the bucket. For Enterprise Frontier Safeguards (EFS, in beta), CloudFormation users therefore contact their Anthropic account team before they select the bucket for a workspace again.